**The "Allocate seats" check in Claude for Government**

**Allocate seats** is a check on the Readiness page in the Claude for Government organization admin portal. While it is unfinished, new members arrive without a seat and cannot send messages. Two parties can clear it: the tenant administrator, or the organization that manages the billing account. An organization owner who sees this check unfinished turns to one of them.